What a service sends back to a Claude Managed Agents sandbox arrives unredacted. That matters when a client in the sandbox swaps a vaulted secret for a session token: the secret is added only on the way out, but the token in the response lands in the sandbox in full. The recommended pattern is to do the exchange (an OAuth client-credentials grant, say) on your side and vault the token it yields. The underlying rule is that secret substitution for `environment_variable` credentials is outbound only.